# Decision Guide: Which Object to Call in the Windows Zoom Video SDK

In the Windows (C++) Zoom Video SDK, the right object depends on whose stream or data is involved. The answers below come from the SDK Architecture Pattern guide in the video-sdk skill of the partner-built Zoom plugin, part of Anthropic's knowledge-work-plugins repository. That guide states its three-step pattern as "Get singleton → Implement delegate → Subscribe & use" and says it holds for every feature, including video, chat, screen share and the command channel. Singletons are one-per-feature objects reached from the root `sdk` object, and the delegate is the class whose callbacks receive events.

**Turning your camera on or off?** Use the video helper. The calls `sdk->getVideoHelper()->startVideo()` and `sdk->getVideoHelper()->stopVideo()` act on your own camera.

**Viewing another person's camera?** Skip the helper, because helpers control your streams only and using them for remote users is a mistake. Call `remoteUser->GetVideoCanvas()->subscribeWithView(hwnd, ...)`.

**Sharing your screen?** Get the `IZoomVideoSDKShareHelper` from `sdk->getShareHelper()`, begin with `startShareScreen(monitorId)` and end with `stopShare()`.

**Watching someone else's share?** Subscribe inside the `onUserShareStatusChanged` callback. It hands over an `IZoomVideoSDKShareAction*`, on which the app calls `shareAction->subscribeWithView(hwnd, aspect)`.

**Exchanging custom data?** The command channel handles this. Choose `sendCommandToAll` for everyone or `sendCommand` for one user, and receive commands in `onCommandReceived`.

```cpp
IZoomVideoSDKCmdChannel* cmdChannel = sdk->getCmdChannel();
cmdChannel->sendCommandToAll(L"custom-data");
cmdChannel->sendCommand(user, L"private-data");

void onCommandReceived(IZoomVideoSDKUser* sender, const zchar_t* cmd) override { }
```